**My custom `pdf-processing` Skill bundles a `FORMS.md` guide. A user only asked for a summary of a PDF, so does Claude open that guide anyway?**

No. Take the request "Extract the text from this PDF and summarize it." With a model that supports Agent Skills, such as `claude-sonnet-5-5`, Claude triggers the Skill by reading its main instructions file through bash:

```bash
cat pdf-processing/SKILL.md
```

Those instructions enter the context window. Claude then determines that the task has no form filling in it, leaves `FORMS.md` unread, and completes the extraction and summary from `SKILL.md` alone. The unread guide stays on the filesystem and costs zero tokens.

This `pdf-processing` Skill is a custom one, separate from Anthropic's pre-built `pdf` Skill.